**Did a reviewer decide this library submission?**

Some submissions to the organization library are accepted or denied by a library reviewer, and others are accepted on submission without one. Anthropic's Compliance API marks the reviewed ones "review" and the unreviewed ones "open" on the `org_library_submission_resolved` record from `GET /v1/compliance/activities`. The value reflects the path this one submission took, regardless of the organization's Publishing setting. It is stored in `publish_policy`, a name that on `org_library_submission_created` records refers instead to the organization's setting at submission time.